**Q: I have a coordinator agent delegating to subagents in Claude Managed Agents, and I'd love to see what each one is doing while it happens. Possible?**

Yes. The July 2026 Claude Cookbook recipe "Multiagent: watch a curriculum team work in real time" streams a coordinator and its subagents live using per-thread event deltas, which are incremental event updates delivered for each thread. That lets you follow the threads separately as the work proceeds. The same recipe demonstrates three other Claude Managed Agents capabilities that help with a team like yours. You can seed the session with starting events through `initial_events`. You can set model effort per agent, so the coordinator and a subagent can use different effort settings. Finally, you can update agents without the version round trip.